# Worked example: from one analyst's memo to a firm-wide skill library

The Claude adoption roadmap in Anthropic's guide "Claude for the financial industry" uses an illustrative credit analyst to show a pilot that is working. This example starts with her skill and follows the roadmap's advice on what happens to such skills afterwards.

**During the pilot.** The analyst has been running a memo workflow by hand. She turns it into a skill with three things embedded: the firm's template, its credit policy and its approval flow. The rest of the organization can begin using the skill immediately. Anthropic treats this behavior, champions on pilot teams building skills of their own, as a strong signal of success.

**At the scale phase.** Skills and plugins that worked in the pilot are rolled out to more teams through admin-managed plugin marketplaces. A new hire starts on day one with already encoded workflows, which makes onboarding faster.

**Distribution.** Anthropic recommends provisioning plugins at the admin level rather than letting individuals install them ad hoc. It gives three reasons: teams stay consistent, security controls apply from the first user, and there is a single place to push an update when a workflow improves.

**Reuse by other teams.** Over time skills compound, because one built for a given team can be adapted for another whose work shares workflows or structure. The roadmap's example pairs a fraud review workflow with an AML (anti-money laundering) check workflow, which share most of their structure. Adding a second team usually goes faster than adding the first, and the firm's skill library grows. The firm can expect to see skills shared across teams and declining support tickets asking "how do I do this."